**Letting the model retry after a denial**

To tell the model it may try again after a permission denial in Claude Code, have a hook output JSON that sets `hookSpecificOutput.retry: true`. The flag has no effect on no-verdict denials. Exiting with code 2 or writing to stderr accomplishes nothing here, since the denial came first and both are ignored. The hook event that works this way is `PermissionDenied`.